**I detect the Claude docs server by checking for a tool called `search_docs`. A reviewer flagged that as a bug. Why?**

Your reviewer has a point: the tool name alone does not identify the Claude Platform docs MCP server. Other MCP servers can expose a tool with the identical name, so your check could match a `search_docs` tool that belongs to a different server. Test the server's name instead. A tool is part of the Claude Platform docs MCP server only when its server's name contains `claude-platform`. In Claude Code, `mcp__claude-platform-docs__search_docs` passes that test. If no server in the session has such a name, treat the Claude docs tools as unavailable and fall back to a web fetch tool or `curl` on the platform.claude.com docs URL.